**A teammate added this Claude Approvals policy. Can someone explain it? I read `seats: 2` as two reviewers besides the author.**

```yaml
# .claude/approvals.yml
version: 1
mode: observe
rules:
  - purpose: "A change takes two people, and Claude doesn't approve."
    paths: ["**"]
    verdict: { claude: comments, seats: 2 }
    advisory: [claude/code_review]
```

That reading is slightly off: `seats: 2` asks for two people, and one of them can be the author. The other parts work like this:

- `mode: observe` starts the policy in observe mode, where the pull request check shows what the policy would decide without enforcing it.
- `purpose` records why the rule exists.
- `paths` names the files the rule matches, and `"**"` means every file.
- `claude: comments` means Claude doesn't approve.
- `advisory: [claude/code_review]` keeps automatic Code Reviews running.

Claude Approvals is in public beta on Team and Enterprise plans.